A fitness-coaching app streams Claude's replies and saves each one by joining the text fragments it showed on screen. When the saved turn goes back with a workout-log tool result, its reasoning blocks lack the encrypted string that the Claude API sent.

That string is the thinking block's `signature`, which the API uses to verify that Claude wrote the block and to restore the reasoning later. In a stream, the block starts with an empty signature, and the real value comes in a separate `signature_delta` event. Code that collects only text never records it.

The fix is to build the final message with the SDK's helper for the app's language, so that each thinking block keeps its signature. The app can still render events live, then add the final message's `content` to `messages` as one unchanged assistant message.